**Who decides team membership and data use on Claude Team and Enterprise plans?**

Deciding who may join a team in Claude for Work falls to the customer organization. So does telling Anthropic how the data submitted by the team's Users can be used. Both powers apply to commercial customers on the Team or Enterprise plan, and both follow from one role: under Anthropic's Commercial Terms of Service, the customer is the "Controller" of the data that its Users submit.